**Q: credentials first or docs first? connecting Claude to a remote MCP server**

Docs first. For a remote MCP server, meaning a company-deployed server that you reach with the Anthropic MCP connector API for remote access to services and tools, the sequence has three steps:

1. **Documentation.** Review what has been written for the particular server you want.
2. **Credentials.** Make sure you have the authentication credentials that are needed.
3. **Connection instructions.** Follow the server-specific directions that the providing company gives.

Credentials therefore sit in the middle, after the reading and before the connection work. Before you actually connect, also examine the server's security practices and terms, and only connect to a remote MCP server that you trust.